An engineer at a logistics startup has the question, the retrieved shipping policies and her instructions ready as text. She is unsure whether to spread them over several messages and what length limit to set for the reply.

Level 3 of the Claude Cookbook's retrieval augmented generation (RAG) guide, published in July 2024, offers a working reference. It assembles the query, the re-ranked documents and the instructions into one string called `prompt` and sends that string as a single user message through the Python `anthropic` library:

```python
response = client.messages.create(
    model="claude-haiku-5-5",
    max_tokens=2500,
    messages=[{"role": "user", "content": prompt}],
)
```

The model is `claude-haiku-5-5`, `max_tokens` is 2500, and the `messages` list has exactly one entry with the role `user`. The call passes no other parameters. She can copy this shape and fill `prompt` with her own policies and question.